**Authenticating Claude Code where nobody can log in**

CI pipelines and other automated runs of Claude Code may have no way to complete an interactive login, yet a session without a valid credential fails with `Not logged in · Please run /login`. For those environments, have a script retrieve a key when Claude Code starts. You configure that script as an `apiKeyHelper`.